**Comparison: A Question, a Scenario and a Dashboard**

Anthropic's guide "The AI Investment Firm" casts Claude as a chief of staff for portfolio managers and for the deal partners who lead transactions at private-markets firms. Along with ranking the morning's news by exposure, the role covers answering questions about positions and portfolio companies and running scenarios in the analyst's model, so that decisions on sizing and pricing rest on the team's numbers. Three of the guide's use cases are compared below.

| | Question | What-if scenario | Dashboard |
|---|---|---|---|
| Example | "What's my beta-adjusted net in European cyclicals?" | "exit at 9x in year four" | Cross-asset moves around an event |
| Second example | "Which portfolio companies are behind plan this quarter?" | "gross margin down 200 basis points and the buyback halves" | A roll-up of portfolio-company metrics |
| What Claude draws on | The firm's position, portfolio and risk systems | The analyst's Excel model | The firm's connected data |
| What comes back | An answer | Flexed drivers and a list of exactly which cells changed | An interactive dashboard |

Questions are asked in plain English in Claude Enterprise by portfolio managers and deal partners. Claude reaches the firm's systems through connectors, the links that supply it with context, and works inside a project scoped to that team.

For scenarios, the guide points to what the list of changed cells allows: the team can check the math cell by cell and focus its discussion on whether the assumptions hold.

Dashboards are created on demand, and the guide names portfolio managers as the people who ask Claude for them.